**No `reachable` in the output doesn't always mean blocked**

An operator of self-hosted Claude Managed Agents probes `168.63.129.16` (Azure's DNS) from a sandbox pod, gets an error about the pod, and notices that `reachable` wasn't printed. Treating that as a pass would be a mistake, since an error about the pod or the probing tool means that no test took place. Real blocking looks quieter, with `kubectl` giving only an exit code. The distinction applies to the manual startup-check test, which runs `nc` in the sandbox's `worker` container:

```bash
kubectl -n cma exec <pod-name> -c worker -- nc -z -w 3 168.63.129.16 53 && echo reachable
```